**Q: We're writing our first Claude Approvals policy and honestly have no idea where to begin. Is there a template, and how do we choose?**

There are two starter policies to copy, and one question separates them: can Claude approve? A Claude Approvals policy file, `.claude/approvals.yml`, sets who has to approve a GitHub pull request.

If Claude may approve, copy "Let Claude approve when Code Review passes". A pull request that passes Claude's review then usually needs only its author. If you'd rather Claude didn't approve, copy "Keep two people on each change". A pull request then usually needs one person besides the author, and Claude only comments.

Both start in observe mode, where the check shows what the policy would decide. Both also require two people on changes under `.claude/`, so have two people with write access before enforcing.